**My program definitely prints its text, so the exit code shouldn't matter, right? Yet the Claude Desktop status line is blank and the log says `ended with exit code`.**

The exit code does matter. Claude Desktop on third-party (3P) hides the status line, the line of organization text above the message box, whenever the program ends with any code other than 0. That holds even when the program printed a line before it exited. The `sessionStatusLine` entry in `main.log` that says `ended with exit code` reports the code your program returned, though not its output. Find out why the program fails, make it finish with 0 when it succeeds, and restart Claude Desktop. Users see no error while the line is hidden, and the next successful run brings it back.